Every morning Tomás, a mobile developer, pastes the current sprint goal at the top of his first message to Claude Code. A few messages later he forgets to repeat it. He would also like requests such as "deploy to production" to be refused before any work starts.

Both wishes fit the `UserPromptSubmit` hook. Hooks in Claude Code are user-defined handlers, such as shell commands or HTTP endpoints, that run automatically at specific points in a session. `UserPromptSubmit` runs when a prompt is submitted, before Claude processes it, so the handler sees the text first.

At that point a hook can do three jobs: add context based on the prompt or conversation, validate prompts, or block certain types of prompts. For Tomás, printing the sprint goal as plain text on exit code 0 adds it to Claude's context, and returning `decision` set to `"block"` rejects the deploy request.